# Genspark: A Timeline from AI Search to the Super Agent

This chronology follows Genspark, an AI workspace company, as Anthropic's customer story describes it.

**2023.** Kay Zhu, Genspark's co-founder and CTO, began thinking about the ReAct-style agentic loop, a design in which a model decides each next step and follows no fixed plan. For two years he tested it against every new frontier model, roughly every three months. The failures never varied: the model fell into infinite loops, repeated the same error, or did not recognize when it had enough information to stop.

**Mid-2024.** Genspark came out of stealth as an AI search product. It later expanded into parallel search and then asynchronous deep research, which ran for several minutes and emailed the user a finished analysis. Zhu explained that a product positioned as search had to answer in one second, or ten at most. "Ten seconds was too short for the system to do meaningful work," he said.

**Early 2025.** Zhu tried the loop again at home with Claude Sonnet 3.7, then the newest Claude release. By his account it knew when to stop and which tools to call, and it knew what alternative to try when a tool returned an error message. That recovery behavior was the missing piece. Genspark rewrote its product around it and launched the Super Agent.

**After the pivot.** The story reports that Genspark surpassed $250 million in annual recurring revenue. Its account of outcomes also says that the Super Agent helped the company grow past $200 million in annualized revenue.

**At the time of the story.** A team of roughly 50 engineers had been shipping major versions of AI Workspace on a roughly two-month cadence. Version 3.0 was the most recent release, and 4.0 was already in planning.